`configs` settings on a beta browser toolset driver (Anthropic Python and TypeScript SDKs) are enforced in both directions. Disable a member, meaning a browser operation, and the SDK refuses Claude's call to it ahead of any driver code. Enable a member that the class hasn't implemented, and the outcome is a configuration error. One exception applies to the second rule: a class that overrides `execute` doesn't trigger that error.

```python
# Valid when MyBrowser, your driver, implements read_console or overrides execute
browser = MyBrowser(backend, configs={"read_console": {"enabled": True}})
```